**Moving the point at which history is compacted**

History on a self-hosted Claude Managed Agents server is compacted, by default, when a turn's context reaches about 90% of the model's context window. An operator who wants a different point for a model picks a token count of `50000` or more and pairs it with the model's ID. This works only for models that support compaction. The pairs are written in the settings file, the only place they can be set, under `compaction.triggers`.